**Recovering from denied S3 access in Bedrock Managed Agents**

Suppose S3 has refused the sandbox's execution role in a beta Managed Agents session on Amazon Bedrock, and you have corrected the problem. One new message is what triggers another attempt at the mounts and copies; earlier accepted messages are retained, so leave them unsent. Avoid waiting for a `session.status_idle` event if the session was idle already, since none will come and the old stop reason stays. A turn that was running may instead have ended with `retries_exhausted`. This handling belongs to `s3_access_denied_error`, whose `retry_status` never takes any value but `exhausted`.